`getting-started` is a component of Google Search Console by Markifact, a plugin in the Claude marketplace. It teaches how to use the Markifact plugin to discover and run marketing operations, to select connections and accounts, and to work with files. The plugin's listing says to use this component for onboarding or for guidance on the plugin's workflow.